# What `allowManagedModsOnly` keeps out of a Claude Code session

Claude Code arranges plugins in tiers. Those a person installs sit in the `user` tier, beneath the organization's prepend tier and above its append tier. The built-in `sec-default` mod has an administrator option, `allowManagedModsOnly`, under which the only mods (plugins driven by a hooks module) that load are the organization's managed deployments and Claude Code's built-ins. A person's hooks module is turned away whenever it loads or reloads, whether it was installed, passed with `--plugin-dir` or kept in the mods folder. One that was running when the option was set runs until its next load. The option leaves settings hooks, status lines and `/goal` alone and does not reach `claude plugin test`, which loads nothing into a session.

The judgement rests on the tier the CLI pins on the module and ignores what the module claims about itself. A personal copy that borrows an organization mod's name is still `user` tier and stays out. An organization's plugin that no list seats also lands in the `user` tier, so it loses its module while keeping its command hooks.

In the ordinary case only the module is removed, and none of its hooks, tools or commands joins. The plugin continues past the user tier with `provides.modules` emptied, and its remaining parts load unless the organization's prepended or appended mods refuse or narrow it. The module's top-level code still runs once, in a closed context where no call on `$` is served.

Two cases differ. A plugin with no hooks module, or with one that scans empty, passes, because it has neither a hook nor a `$`. A plugin in a dev-mods folder is refused whole, so its command hooks, MCP or LSP servers, skills, commands, agents, output styles, themes, monitors, settings and `bin/` take no effect. A monitor armed before a later refusal runs on.